The `labels` list in a file frame whose `sensitivity_labels.type` is `found` is not guaranteed to be complete. File frames are the messages that Inference hooks for Claude Enterprise sends to an AI security server during beta file checks, and this list reports the Microsoft Purview sensitivity labels that Anthropic found. It can be empty, or it can miss labels, so a failure to match doesn't show that the file lacks the organization's labels. For an empty list, the server should use its policy for unlabeled files.